**Finding updates to a resource attached to an agent session**

When a resource attached to an agent session gets updated, the Claude Compliance API logs the change along with two identifiers. The resource appears in `resource_id`, with a value such as "resource_01HX...", and its owning session appears in `session_id`, with a value such as "session_01HX...". These entries come from `GET /v1/compliance/activities` under the type `platform_agent_session_resource_updated`, which can be passed to the `activity_types[]` query parameter to filter the feed.

```
GET /v1/compliance/activities?activity_types[]=platform_agent_session_resource_updated
```